A failed **Revoke** on a leaked Claude Enterprise MCP tunnel token has a defined limit. After the revoke fails twice, the Owner moves to the procedure for a compromised MCP tunnel. In every other case the leak response carries on with checking certificates and tokens, and nobody waits for the open connections of a revoked connect token to end first.